# Design note: why MCP puts orchestration in the host

The Model Context Protocol (MCP) architecture in version `2026-07-28` rests on four design principles. They explain why the host, the application process that creates and manages clients, carries so much responsibility and why servers carry little.

**Servers should be extremely easy to build.** Complex orchestration is left to host applications. A server concentrates on specific, well-defined capabilities behind a simple interface, which keeps implementation overhead low. The host takes on client connection permissions and lifecycle, security policy and consent enforcement, user authorization decisions, AI/LLM integration, and the aggregation of context across clients.

**Servers should be highly composable.** Each one delivers focused functionality in isolation. Because all of them speak the same protocol, several can be combined.

**Servers should not read the whole conversation or "see into" other servers.** The complete conversation history remains with the host, and a server is given only the contextual information it needs. Any interaction across servers is controlled by the host, whose process also enforces the security boundaries.

**Features can be added progressively.** The core protocol holds the minimal required functionality. Further capabilities are negotiated when needed, including through extensions to the protocol. Clients and servers evolve independently, and backwards compatibility is maintained.

For a server author, these principles set the scope of the work. A design in which a server expects the full chat history, or expects to inspect another server's state, conflicts with the isolation principle. Combining results from several servers is a host responsibility.